**Keeping a cloud recording indicator in sync in the Zoom Video SDK for Web**

An on-screen indicator for cloud recording needs to follow the recording's current state. The Zoom plugin's example for the Zoom Video SDK for Web uses a single test: the indicator appears if the state equals 'Recording' and is hidden otherwise, so 'Paused' and 'Stopped' both remove it. Those three strings are among the possible values of `payload.state`. The SDK delivers them through the `recording-change` event whenever the cloud recording state changes.

```javascript
client.on('recording-change', (payload) => {
  if (payload.state === 'Recording') {
    showRecordingIndicator();
  } else {
    hideRecordingIndicator();
  }
});
```